**What happens with empty or very short compaction `instructions`?**

*Our config template always sends `instructions`, sometimes blank, sometimes one line like "focus on open bugs". How does the Claude API treat each?*

In on-demand compaction (beta `compact-2026-09-04`), a blank value counts as absent, so the server's summarization prompt is used. A non-blank value replaces that prompt entirely. Your one line becomes the whole prompt, and nothing from the server's version is kept around it. You therefore need to ask for text only and no tool call yourself, for example: "Summarize the conversation, focusing on open bugs. Respond with text only and do not call any tool." A summarization call that ends with `stop_reason` `tool_use` returns a 200 with empty `content` and no `compaction` block.